A developer building a science tutoring app notices that some explanations end mid-sentence, with no error raised. The request succeeded, so nothing in the exception handling caught it.

On the Claude Messages API, the clue is the `stop_reason` field, which every successful response carries to say why Claude stopped generating. A value of `"max_tokens"` means the output reached the `max_tokens` limit set in the request, so the text is truncated. The app can raise the limit or make another request to continue the answer. This Python example forces the situation with a tiny limit:

```python
client = anthropic.Anthropic()
response = client.messages.create(
    model="claude-opus-5-6",
    max_tokens=10,
    messages=[{"role": "user", "content": "Explain quantum physics"}],
)

if response.stop_reason == "max_tokens":
    print("Response was cut off at token limit")
```

Requests that enable Resumable Messages (beta), where one turn can span several requests, follow that feature's own steps for this stop reason instead.